**What `BetaManagedAgentsPrecondition` refers to during a rename**

`BetaManagedAgentsPrecondition`, the optional condition on a memory update in the beta Memories API for Claude Managed Agents memory stores, asserts the current state of the memory being updated. This holds even when the update changes the memory's `path`. In that case the precondition still refers to the memory's current content, and it does not refer to the destination path.